**WSL installation of Claude Code**

WSL is one of the two ways to run Claude Code on Windows, the other being a native install. A WSL setup uses the Linux installer. Open your WSL distribution and run it there:

```bash
curl -fsSL https://claude.ai/install.sh | bash
```

Both the installation and the launch of `claude` happen inside the WSL terminal. PowerShell and CMD are not used for either step.